Options are one of four asset classes, with equities, bonds and crypto, that a Public investor can work with inside Claude. Four tool names begin with `get_option_`: `get_option_chain`, `get_option_expirations`, `get_option_greek` and `get_option_greeks`. These, and a further tool called `get_strategy_quote`, come with the Public Holdings connector in the Claude marketplace.